**Q: What should I actually type into Claude Cowork to get a useful post-earnings model update?**

State the situation, then list the steps. With your model folder attached and the S&P Global connector enabled, a prompt like this works:

```
ACME just jumped 8% after hours — what's driving this? I need to update my model and build a page for tomorrow's PM meeting.

Steps:
- Pull the earnings release and call transcript from S&P
- Read my model in the folder and flag where my forecast was off
- Tell me which assumptions the transcript doesn't support
- Give me a brief I can take into Excel — cell refs, what to change, why

Show me the flags before I touch anything.
```

The fourth step produces the brief that you take into Claude for Excel for the cell edits.